**Claude Enterprise compartment ID**

A Claude Enterprise organization has a single compartment ID. Compartment IDs are the values listed in the AWS KMS key policy condition that limits use of a customer-managed encryption key (CMEK). To get the Enterprise one, go to claude.ai, open **Organization settings**, and then the Data and privacy page (https://claude.ai/admin-settings/data-privacy-controls). Copy the ID from your key in the **Encryption keys** section.